**Which feature toggles in Zoom Client View's init call are false unless I change them?**

Three of them. When you call `ZoomMtg.init()` in the Zoom Meeting SDK Web Client View (the full-page Zoom meeting interface for web apps), `isSupportSimulive`, `disableVoIP` and `disableReport` all default to `false`. Read the names carefully, because `false` means different things here. `isSupportSimulive` enables Simulive, so Simulive stays off until you pass `true`. The other two are "disable" flags: `disableVoIP` disables VoIP and `disableReport` disables the report feature, so with their default of `false` neither feature is disabled. Passing `true` to either of those two is what turns the feature off.